**A teammate says status reminders improve updates on Claude Sonnet 5.5 in any configuration. Accurate?**

That overstates it. The documented result comes with two conditions: Claude Sonnet 5.5 runs at `high` effort, and it has a tool for messaging the user. In that setup, a one-turn reminder such as "The user hasn't heard from you in a while: say in a few words what you're doing, then continue." brings more frequent updates and shortens the longest silences, with no measurable change in task quality.

The reminder goes after the latest tool results as a turn-scoped system message (in beta). Stop after two or three if the turn stays quiet, since frequent harness text in that position can look like prompt injection to the model.